Creating a Zoom meeting and updating one fall under different rate limit categories: Create Meeting is Medium, while Update A Meeting is Light. List Meetings, List All Recordings and Get Past Meeting Participants are also Medium. Get A Meeting, Get Meeting Recordings and Add Meeting Registrant join the Light group, and Get Daily Usage Report and List Devices count as Heavy. These endpoints are the examples chosen by "Rate Limiting Strategy", a page of the Zoom plugin in Anthropic's knowledge-work-plugins repository.